**I set `max_tokens` once and figured it capped my Claude agent's entire run. The loop used far more than that. What happened?**

`max_tokens` applies to one response. The Claude API enforces it, the model can't see it, and it doesn't add up across the requests of a loop. That makes it a stop, a limit enforced from outside the model. With thinking on, it covers thinking and tool calls as well as text, so a low value can end a request before any answer is written.

The token limit that counts across the loop is a task budget. It is a signal: the model sees the allowance counting down and can pace itself, but nothing enforces it. A budget that is too tight can make the model stop early or scale the task down.